**In Python, do I make two calls to see what a Claude Tag Bundle can write to and what it can only read?**

A single call returns both lists. Pass the Bundle's `capp_` ID to `retrieve` in the Claude Tag API (beta, Claude Enterprise organizations only):

```python
client = anthropic.Anthropic()

result = client.beta.organization.claude_tag.bundles.repositories.retrieve(
    "capp_011CZkZjLP1cWxj5EtMmdgbq"
)

for repository in result.repositories:
    print(repository)
```

The JSON response looks like this:

```json
{
  "type": "bundle_repositories",
  "bundle_id": "capp_011CZkZjLP1cWxj5EtMmdgbq",
  "repositories": ["acme-labs/*", "acme/api"],
  "read_only_repositories": ["acme/docs"]
}
```

GitHub repositories with write access appear in `repositories`, and those that Claude may only read appear in `read_only_repositories`. The `bundle_id` field identifies the Bundle, and `type` is `bundle_repositories`.